Rafael's company uses a custom base URL that points at a server on an internal address, 10.20.0.5. After he installs agent sandboxes in his cluster, they cannot reach it.

Self-hosted Claude Managed Agents (CMA) sandboxes, installed on Kubernetes with the `cma-sandboxes` Helm chart, dial the CMA server directly for every session. The chart's internet policy excludes private ranges such as 10/8, so a server on a private address is blocked with them. `egress.cmaServer` opens it through a policy of its own, `cma-sandbox-to-server`, in either of two forms: `cidr` for a private address outside the cluster, or `pods` (a `namespace` and `matchLabels`) for a server inside it. With either, `port` is the server's port.

```yaml
egress:
  cmaServer:
    cidr: 10.20.0.5/32
    port: 443
```

Exactly one of `public: true`, `pods` and `cidr` may be set, so Rafael removes `public: true`.